# How to run and observe a dynamic workflow in Claude Managed Agents

Some jobs consist of many pieces, such as reviewing hundreds of documents. For these, a Claude Managed Agents agent can use dynamic workflows, available in beta since October 9, 2026. A *workflow* is a program, written by the agent, that runs many agents in phases and merges what they produce. The server executes it in the background, and that execution is called a *workflow run*.

**1. Send the beta header.** Dynamic workflows use `managed-agents-2026-04-01`.

**2. Enable the feature on the agent.** Give the agent's `multiagent` field this value:

```json
{"type": "multiagent_20261001", "workflows": {"type": "enabled"}}
```

**3. Say when a run should start.** The agent takes its guidance from its system prompt. A line such as "Start a workflow run when a request covers more than fifty documents" tells it when you want one.

**4. Watch the event stream.** Each run reports through `workflow_run.*` events on the session's event stream, so have your listener handle events with that prefix.

**5. Add tracing if you use an observability platform.** OpenTelemetry export, in beta since October 14, 2026, traces Claude Managed Agents sessions as well as Messages API requests. Spans, the records that make up a trace, come from two places. The Claude SDK emits them in Python, TypeScript, C#, Go, Java, PHP, and Ruby. For spans from the API itself, add an OpenTelemetry destination in the Claude Console.

Scheduled deployments are a separate Claude Managed Agents feature from dynamic workflows. Teams that work through Claude Platform on AWS have been able to use scheduled deployments there since October 14, 2026.